**Compile time and run time in the Anthropic TypeScript SDK**

Two separate systems act on a call to the Claude API made with `@anthropic-ai/sdk`. The TypeScript compiler checks your code against types written for the documented API. The SDK then builds and sends the request while the program runs. Only the first performs type checks. The SDK doesn't verify at runtime that a request matches its type, and it hands back extra response properties without validating or stripping them.

An undocumented parameter is therefore first a compiler problem. A `// @ts-expect-error` comment above the parameter settles it:

```typescript
const message = await client.messages.create({
  max_tokens: 1024,
  messages: [{ role: "user", content: "Hello, Claude" }],
  model: "claude-opus-5-6",
  // @ts-expect-error baz is not yet public
  baz: "undocumented option"
});
```

Reading an undocumented response property works with the same comment on the response object. Casting that object to the required type is the alternative.

Silencing the compiler says nothing about delivery, which follows runtime rules. Extra parameters normally land in the body of a `POST` request or the query of a `GET` request. The SDK discards them without notice on `DELETE` requests and on calls that have no query or body parameters of their own. `client.messages.batches.retrieve()` is such a call, so it needs a request option in the last argument: `client.messages.batches.retrieve(id, {}, { query: { baz: "value" } })`.

The `body` request option serves those same calls, and it is the wrong tool for the Messages example above. It swaps out the whole request body, so on `client.messages.create()` it removes `model` and `messages` from what is sent.